**I have an idea for a new MCP protocol feature. Is there anything worth checking before I spend weeks writing it up?**

Check the Model Context Protocol (MCP) roadmap first and see whether your idea fits its current focus. Protocol changes are made through a Specification Enhancement Proposal (SEP), and SEPs that fall within the roadmap's priority areas get expedited review.

The roadmap check is the first of four steps in proposing a protocol change. After it, you bring the idea to the working group that covers the area, draft a SEP that the group sponsors, and the sponsor takes the SEP to the Core Maintainers for review.